**Self-hosted runners and the MCP Registry publish job**

Self-hosted runners should not run the GitHub Actions job that publishes a server to the MCP Registry when the repository is public. On public repositories, pull requests from forks may be able to schedule jobs onto those machines. The advice holds regardless of how the token's GitHub environment is configured. The example workflows for the registry, which is in preview, use this runner setting:

```yaml
runs-on: ubuntu-latest
```